**Collecting the output of a finished batch**

Results from the Claude Message Batches API are delivered as a `.jsonl` file, and their order may differ from the order in which the requests were submitted. Position in the file is therefore unreliable for pairing a result with its request. The developer-provided `custom_id` on each request, such as `"my-custom-id-1"`, is the way to match them. The address of the file is given only after processing of the batch has ended, in the `results_url` field of the `MessageBatch` object.